On her laptop, a marketing operations specialist keeps a folder with brand instructions, a helper script and a spreadsheet template. She has been writing code to open each file one by one and wonders how to hand the whole folder to Claude. Such a folder is a custom skill once it contains a `SKILL.md` file, and the Anthropic Python SDK can upload it in a single call. The Claude Cookbook custom Skills tutorial (published October 15, 2025) uses the `files_from_dir` helper, imported from `anthropic.lib`, which takes the path of the local directory:

```python
from anthropic import Anthropic
from anthropic.lib import files_from_dir

client = Anthropic(api_key=API_KEY)
skill = client.skills.create(
    display_name="My Skill",
    files=files_from_dir("path/to/skill")
)
```

`display_name` is the human-readable name of the skill. She should pick one that no existing skill uses, since display titles cannot be duplicated.